A physicist set up a lab machine under his personal Claude login and now wants it under his institute's account. He signed out of Claude Code on the machine, expecting a clean start, but the machine is still tied to the old login.

On a machine connected to Claude Science (beta, paid Claude plans) as your own compute, signing out of Claude Code doesn't change the account. Switching is done through the **Add compute** command, the one run on the machine to connect it. He adds this flag to the end of that command and runs it:

```
--switch-account
```

The sign-in on the machine should match the Claude account and organization he uses in Claude, which in his case means the institute's.